An audit of credentials for Claude on the `bedrock-mantle` endpoint might turn up a bearer token that is tied to an IAM user and has no expiration date. Such a token never expires, and it acts with the permissions of the user that it belongs to. Had a date been set, the token would work until that date. This is a long-term Amazon Bedrock API key for Claude in Amazon Bedrock, a type that AWS advises using for exploration only.